**Finding out what idle sessions have cost**

To put a cost on sessions sitting idle in a Claude Code self-hosted environment, a public beta for Team and Enterprise plans, match Claude Code's cost counter against the runner's idle-time metric in Prometheus. The runner side has no `ccr_session_id` label, so `label_replace` builds one from `session_id` by turning the `session_` prefix into `cse_`:

```text
sum by (ccr_session_id) (claude_code_cost_usage_total) and on (ccr_session_id) label_replace(claude_code_self_hosted_runner_session_idle_seconds > 600, "ccr_session_id", "cse_$1", "session_id", "session_(.*)")
```

The two metrics involved are `claude_code_cost_usage_total` and `claude_code_self_hosted_runner_session_idle_seconds`.